**I write `for await (const message of query(...))` inline, so there's nothing to call `interrupt()` on. How is this done in the TypeScript Agent SDK?**

Assign the return value of `query()` to a variable. That value is a `Query` object, which you can both iterate and interrupt. The `prompt` should be an async generator of `SDKUserMessage` objects, called `messages()` here. This version interrupts three seconds after the session starts:

```typescript
const conversation = query({ prompt: messages() });

let responses = 0;
for await (const message of conversation) {
  if (message.type === "system" && message.subtype === "init" && responses === 0) {
    setTimeout(async () => {
      await conversation.interrupt();
    }, 3000);
  } else if (message.type === "result") {
    responses += 1;
  }
}
```

If the interrupted response is the last one, the loop throws after yielding its error result, so use `try`/`catch`.